To follow one complaint, a support engineer at a home-appliance warranty service compares her app's log of a call against notes on what Claude did while handling it, matching them by timestamp. She wants a single record.

Setting up both kinds of OpenTelemetry tracing for Claude gives her that. With SDK tracing and API tracing running together, a request's SDK spans and API spans land in one trace. A span is one step, such as a model request or a tool use.

The combination has three conditions:

1. Both setups are needed: a tracer provider registered with the Anthropic SDK, and a destination added in the Claude Console or with the Admin API.
2. It requires the Admin permission.
3. It is supported only on the Claude API, Claude Platform on AWS, and Claude Models on Google Cloud (Anthropic managed).